Keeping tunnel clients connected through an upgrade means leaving one credential alone. For a Claude Enterprise MCP tunnel on release 3.0.0 or later, such as one that was upgraded from an alpha release, rotating this credential cuts off the clients that rely on it, so it shouldn't be rotated as part of an upgrade. The credential is the Beta token, shown on the tunnel's page in claude.ai.